The `Effort` enum in the Claude API C# SDK has the values `Effort.Low`, `Effort.Medium`, `Effort.High` and `Effort.Max`. The chosen value goes inside the request's `OutputConfig` object. Pairing an effort value with adaptive thinking, which is requested through `ThinkingConfigAdaptive`, gives the caller control over the balance between cost and quality.

```csharp
Thinking = new ThinkingConfigAdaptive(),
OutputConfig = new OutputConfig { Effort = Effort.Medium },
```